# Decision guide: portfolio data in the pre-meeting prep doc

The pre-meeting skill of Anthropic's Claude for Financial Advisors plugin asks a portfolio platform (for example Orion Connect, Addepar or Envestnet/Tamarac) for household and per-account data covering the review period: holdings, market values, performance vs. benchmark, allocation vs. target and drift, realized/unrealized gains, income and fees, cash balances and large flows. What the skill has Claude present depends on three checks.

**Does the connector expose reconciliation status?** If it does, as when Envestnet/Tamarac returns `reconciliationStatus` / `lastReconciliationDate`, the status is pulled and surfaced. Stale or unreconciled data is flagged before any balance built on it is quoted.

**Is the benchmark return tied to this household or account?** A benchmark field can hold a plausible return for an asset-class index instead of the household's assigned benchmark.
- Tied, as in a performance report that states the household's benchmark: present it as the household's.
- Not tied, as with a bare benchmark field returned for a position or an index: name what it is measured against, or mark the comparison "— pending assigned benchmark".

**Does the system run reports but return no holdings?** Then Claude follows the plugin's `partials/rules/report-only-systems.md` and runs the report for the period under review.

| Review | Report period |
|---|---|
| Quarterly | QTD |
| Annual | YTD or 1yr |
| Ad hoc | The advisor's window |

If no report can be run, or none returns data for the period, the prep doc states the AUM (assets under management) figure it has and marks performance, drift, fees and flows "— pending [system] report". AUM is not presented as the full portfolio picture. Where the custodian is connected, the AUM figure is the custodian's.